Kenji uses Claude Code through Amazon Bedrock and edits files in his own editor during sessions. His shell profile, inherited from a colleague, sets `CLAUDE_CODE_DISABLE_EXPERIMENTAL_BETAS`, and he wonders whether it affects the cost of the notes Claude Code adds about changed files.

It does. Claude Code appends system context mid-conversation, such as file-change notices, and marks that block for prompt caching on every provider and connection. The exception is when `CLAUDE_CODE_DISABLE_EXPERIMENTAL_BETAS` is set: the block is then sent uncached.

Bedrock itself is not the obstacle. At the provider's own endpoint, Amazon Bedrock and its Mantle endpoint, Google Cloud's Agent Platform and Microsoft Foundry all cache the block the same way the Claude API does. If Kenji has no need for the variable, leaving it unset restores the marking. Through a gateway or base-URL override, the result depends on how `cache_control` markers are handled.